Mei's release shortcut for her game studio needs two pieces of information: where to ship and which build. Teammates routinely supply only the first. She wants the omission caught up front, with a reminder of the correct way to type it.

For Claude Code plugin commands, the command-development reference in Anthropic's plugin-dev plugin (plugin-features-reference.md) gives a required-arguments pattern:

```markdown
---
description: Create deployment with version
argument-hint: [environment] [version]
---

Validate inputs: !`test -n "$1" -a -n "$2" && echo "OK" || echo "MISSING"`

$IF($1 AND $2,
  Deploy version $2 to $1 environment,
  ERROR: Both environment and version required. Usage: /deploy [env] [version]
)
```

`$1` and `$2` are the first and second positional arguments. The line run through the `` !` `` bash syntax prints `OK` when both were supplied and `MISSING` otherwise. The example's `$IF` block then deploys or gives an error, and that error carries the usage line `Usage: /deploy [env] [version]`.